# From created to connected: the stages of an MCP tunnel

Four stages separate an idea for an MCP tunnel from a working connection, and they take place in different locations. The feature is in research preview on Claude Platform, so stage zero is requesting access at https://claude.com/form/mcp-tunnels.

**Stage 1: servers exist.** A tunnel sends traffic to MCP servers inside your private network. Hosting those servers is not part of what it does. At least one MCP server has to be running there already, or the tunnel has nothing to route to.

**Stage 2: the tunnel is provisioned.** On the **MCP tunnels** page of the Claude Console, you click **New tunnel**, type a name and click **Create tunnel**. The name is mandatory, and it labels the tunnel in the list, on its detail page and in the agent MCP server picker. The domain is not something you choose; one shaped like `abcd1234.tunnel.anthropic.com` is assigned for you. An organization may hold at most 10 active tunnels.

At the end of this stage no connectivity exists.

**Stage 3: the stack dials in.** The tunnel stack is the part that runs in your own network, deployed with Helm or with Docker Compose. Connectivity begins only when two conditions are both true: the stack has dialed in using the tunnel token, and a CA certificate is registered on the tunnel.

**Stage 4: an agent uses the servers.** Back in the Console, you attach the upstream MCP servers, meaning the servers behind the tunnel, to an agent.

The division of labor follows from these stages. Creating the tunnel, registering a CA certificate, retrieving the token and attaching servers to an agent form the Console side of a deployment. Running the MCP servers and the tunnel stack happens on your infrastructure.